Users of Wen's command-line MCP (Model Context Protocol) client complain that one older authorization server makes them create an OAuth client by hand and paste in the ID. That server does not accept URLs as client identifiers, and Wen wants the ID to be obtained without bothering anyone.

The OAuth 2.0 Dynamic Client Registration Protocol (RFC7591) does this: it lets MCP clients obtain OAuth client IDs without user interaction. MCP clients and authorization servers MAY support it, so it is optional on both sides. Wen's client looks for `registration_endpoint` in the OAuth Authorization Server Metadata to see whether the server offers it.

The protocol is deprecated as of MCP version `2026-07-28` and is included for backwards compatibility with earlier versions of the MCP authorization spec. Wen treats it as a fallback and prefers Client ID Metadata Documents, the URL-based mechanism, wherever an authorization server supports them.